# Abandoned Work: The Problem Duvo Set Out to Automate

Duvo, a software startup based in EMEA, builds AI agents for multi-billion-euro retail and consumer packaged goods (CPG) companies. Its agents run procurement, supply chain, and category management processes, and they move across every system involved: ERPs (enterprise resource planning systems), supplier portals, spreadsheets, email, and even phone calls.

The company's term for its target is "abandoned work." It refers to processes worth millions that nobody runs because there aren't enough hours in the day. An operations team knows what needs to happen, but it can cover only the top 20 suppliers and the most urgent issues. The long tail, made up of hundreds of smaller actions worth millions in aggregate, never gets touched.

Anthropic's case study of Duvo explains why traditional automation has stalled on this work. The tasks span systems that don't connect, and no two companies use the same stack. Clean APIs are missing, the IT backlog is years long, and every exception requires judgment. Marek Paris, Duvo's co-founder and CPTO, put it this way: "The reason no one has automated these processes before is that the work crosses too many systems."

Duvo's agents operate enterprise systems through their actual interfaces, the same screens a team was using, and do not rely on APIs that may not exist. Ondrej Romancov, Duvo's Head of Product Engineering, credits two capabilities: "Claude's computer use and MCP integrations are what made this technically possible." MCP stands for Model Context Protocol. Before those capabilities, Romancov said, the heterogeneity of enterprise stacks was an unsolvable problem for automation.